A support team lead wants her agents to look things up in Jira through Claude freely, confirm some actions first, and never touch certain others. She assumes it's all or nothing per app and has been relying on a written rule in the team wiki.

Claude Enterprise custom roles offer finer control. On the Connectors tab of the role editor, a level can be set for all connectors, for each connector (a connected app such as Jira), or for each tool on a connector. The three levels are "Always allow," "Always ask," and "Blocked."

Her administrator sets the Jira connector to Custom, which allows each of its tools to be set individually, and picks a level per tool. The settings apply only to agents whose member role is set to "Custom."